**Pairing session: a word limit that would not go away**

*Ines:* My Python chat app on `claude-opus-5-6` adds a system message asking for a short reply when the reader is on call. It works, but the instruction is still in force ten turns later.

*Tom:* What does the message look like?

*Ines:* Just `role` and `content`, appended to `messages` after the user turn.

*Tom:* Then `clear_at` is at its default, `"never"`. The Claude Messages API delivers that text at its position on each request that contains the message. You want it turn-scoped, which means Claude gets the text for one turn and afterward the entry sits in history without costing tokens.

*Ines:* So I add one field?

*Tom:* One field and a header, since this is a beta. Switch to the beta client and pass the header name in `betas`:

```python
client = anthropic.Anthropic()

response = client.beta.messages.create(
    model="claude-opus-5-6",
    max_tokens=4096,
    messages=[
        {
            "role": "user",
            "content": "Draft a short status update on the database migration for the team channel.",
        },
        {
            "role": "system",
            "clear_at": "next_user_message",
            "content": "The reader is on call: keep this reply under 50 words.",
        },
    ],
    betas=["mid-conversation-system-clear-at-2026-08-21"],
)

for block in response.content:
    if block.type == "text":
        print(block.text)
```

*Ines:* And on the following turn I strip it out?

*Tom:* No, resend it verbatim. Append the assistant reply and then the new user message, and the limit stops reaching the model. The assistant turn has to come in between, because a user message directly after that system message returns a 400 error.